**Where does Claude Platform 101 cover model choice?**

*Claude Platform 101 on Claude Academy: does it help with picking a model? Which part?*

Yes, and it comes early. Model selection has its own lesson, "Choosing the right model", in the opening part of Claude Platform 101. That part is titled "What is the Claude Platform?" and holds three lessons. The first shares the part's name, "What is the Claude Platform?". The second is "Your first API call", and "Choosing the right model" is the third. If you take the course in order, you reach model choice right after the API call lesson and before the next part, "Teaching your agent".